**The `git://` scheme in MCP**

`git://` is the URI scheme that the Model Context Protocol (MCP) specification, version 2026-07-28, assigns to Git version control integration. It belongs to the standard schemes for resources, which are the pieces of data that servers expose to clients as context for language models, each under its own unique URI. Its companions on the standard list are `https://` and `file://`, and implementations remain free to add custom schemes beyond these.